**Can I branch on the 402 response to detect "no credit" separately from "limit hit"?**

The response doesn't give you that distinction. With Linked billing, the beta feature of Claude Platform OAuth that charges requests to a linked Claude organization, the Claude API can return a 402 when nothing on the billed organization's account can pay for a request. The error reference covers it as `linked_organization_spend_limit_reached`, and despite the name, the response doesn't say whether missing credit or a spend limit was the cause.

Handle both causes in one code path. Anthropic won't shift the charge to you on its own. Resending the request as one that you pay for is an option, except for organizations that are limited to billing customers.